**Can I see how the advisor reasoned its way to a recommendation?**

*I'm debugging a Claude Managed Agents session and would love to read the advisor's thinking. If I switch to an advisor that returns readable advice, do I get the thinking as well?*

No. In Managed Agents (beta), the thinking of an advisor, the model that the primary thread consults for guidance mid-turn, is never surfaced to your client. This holds for both kinds of advisor model. A plaintext advisor such as `claude-opus-4-8`, which is valid only when the agent's own model is `claude-opus-4-8` or below, gives you readable advice text without its thinking. A redacted advisor such as Claude Opus 5.6 gives you `[{"type": "redacted"}]` as the content, again with no thinking.